**What Comcast's engineers did with the Claude Mythos Preview finding**

Comcast engineers took several steps after Claude Mythos Preview flagged a critical authentication vulnerability in one of the company's public-facing platforms. They validated the finding against the running application and confirmed that the underlying issue could be reached in practice. The team then traced the root cause, implemented remediation and verified that the vulnerability had not been exploited before the fix. Anthropic described this sequence on October 6, 2026.